Keeping a restartable copy of a streamed tool conversation

An application that may need to restart the Claude API's Python beta tool runner keeps its own message list, and the steps per turn have a fixed order. The assistant's message goes in first. The stop reason is examined second, ending the loop unless it is `tool_use` or `pause_turn`. The tool results go in last, skipped when there are none. The first step uses `stream.get_final_message()` and the last uses `runner.generate_tool_call_response()`.

```python
runner = client.beta.messages.tool_runner(..., stream=True)
for stream in runner:
    message = stream.get_final_message()
    mirror.append({"role": "assistant", "content": message.content})
    if message.stop_reason in ("tool_use", "pause_turn"):
        tool_turn = runner.generate_tool_call_response()
        if tool_turn is not None:
            mirror.append(tool_turn)
    else:
        break
```